An event planner's agent looks up venues and reserves rooms through tools, with the SDK's beta tool runner driving the loop. In testing, the developer notices a declined turn where one of the listed backup models never ran.

A message thread is a likely reason. The backup behavior is server-side fallback, a beta Messages API feature that retries refused requests on another model when the request carries `fallbacks` and the `server-side-fallback-2026-07-01` beta. On a message thread, the API might skip a fallback model. The developer never asked for a thread, but the SDK's beta tool runner uses one by default, so this caveat applies to the agent as written.

The agent shouldn't count on each named model being tried. To see what happened, it can read `usage.iterations`, where a `fallback_message` entry shows that a fallback model ran, and treat a `stop_reason` of `refusal` as unanswered.